Four nearly identical lines in one log made an apprentice at a solar-panel installer think his setup was reconnecting in a loop. A minute earlier the same command had printed nothing, which worried him more.

Both observations are normal for the quickstart stack of MCP tunnels, a Claude Platform research preview that connects Claude to private MCP servers. He was running these checks:

```bash
docker compose logs mcp-proxy | grep "route configured"
docker compose logs cloudflared | grep "Registered tunnel connection"
```

In a healthy stack, `mcp-proxy` (the proxy container) shows one `route configured` line, for the `echo` route that leads to the sample server. The `cloudflared` container shows four `Registered tunnel connection` lines, so four is the expected count. The blank output came from asking too early. Startup takes a few seconds, and the remedy for empty results is to run the log commands again.